**Do I need a paging loop to list a Claude Tag Bundle's repositories?**

No loop is needed. The Claude Tag API (beta, limited to Claude Enterprise organizations) sends a Bundle's write access list and its read-only list together in one unpaginated response. The entries come already sorted, by Unicode code point and without regard to case. Don't look for a writable repository among the read-only entries, since write access places it in the write access list alone. The two fields are `repositories` and `read_only_repositories`, and the request that returns them is Get Bundle Repositories.